Marta shares an open-source Claude Code plugin for writing changelogs through her own marketplace. Strangers install it, and before spending a weekend on a rewrite she would like to know whether anyone still runs it. She goes looking for an author's report inside Claude Code.

Claude Code doesn't report a plugin's usage back to its author. Usage is recorded on the machine of each person who installed the plugin, so what Marta can learn depends on her relationship to those people. If she administered Claude Code for their organization, OpenTelemetry events and the Analytics API would give her counts. If they were teammates, she could ask them to check `/plugin`, `/skill-doctor`, `/doctor` or `/usage`. She is in neither position, so Claude Code gives her no usage signal for this plugin. Plugins listed in Anthropic's directory have separate published-usage tracking, described on claude.com.